Lena, a bootcamp graduate on her first agent project, wants a callback that inspects each incoming message and refuses those without a price. She is unsure which arguments it receives and what it must hand back.

In the Python Claude Agent SDK this is a `UserPromptSubmit` hook, which fires before the prompt reaches Claude. The callback is async with three parameters, and the prompt text is at `input_data["prompt"]`:

```python
import re

async def has_dollar_amount_hook(input_data, tool_use_id, context):
    if re.search(r"\$\d+", input_data["prompt"]):
        return {}
    return {"decision": "block", "reason": "I need a dollar amount to process this."}
```

An empty dict allows the prompt, and the `"decision": "block"` dict stops it. She keeps `tool_use_id` in the signature because all hook types share the same one, although its value is `None` for `UserPromptSubmit`. As of March 9, 2026, the `reason` did not reach `ResultMessage.result`, which came back as an empty string.